**Curious about the mechanics. What actually authenticates `git pull` when a Claude Managed Agent runs it on an attached GitHub repo?**

A git proxy on Anthropic's side does. For a repository attached to a Managed Agents session as a `github_repository` resource, three kinds of traffic are routed through that proxy: `git pull`, `git push`, and GitHub REST calls against the attached repository.

The order of events matters. The agent issues the command in the sandbox, the request leaves the sandbox, and only then does the proxy inject the resource's `authorization_token`, which is the GitHub Personal Access Token you supplied. The token itself never enters the container. GitHub MCP tools such as `create_pull_request` use a separate credential, one held in a vault attached to the session.